**Q: How does a protocol from Anthropic's clinical-trial-protocol skill decide whether the treatment caused an adverse event, and what if the investigator can't tell?**

The skill, from the healthcare plugin in anthropics/healthcare, uses a 5-point attribution scale for an adverse event's relationship to the study intervention:

- Not Related: clearly explained by other causes.
- Unlikely: doubtfully related, alternatives more likely.
- Possible: reasonable temporal relationship, but other factors possible.
- Probable: likely related, alternatives less likely.
- Definite: clear temporal relationship, known pattern, no other explanation.

The investigator assesses each adverse event and documents the rationale. When uncertain, the investigator uses "Possible" or "Probable".